Who turns on short-lived, keyless Claude API access for an organization's pipelines, servers, and clusters? An organization admin does, working in the Claude Console. The admin first identifies which service signs the workload's identity token, for example GitHub Actions, and then works through the setup guide for that identity provider. What the admin is configuring is Workload Identity Federation, abbreviated WIF.